**`type` is required inside a Claude Tag `reply_mode`**

The `type` field names the mode inside a `reply_mode` object, and the Claude Tag API (beta, Claude Enterprise organizations only) knows four: `automatic`, `mention_only`, `always_awake` and `thread`. A well-formed value looks like this:

```json
{"type": "mention_only"}
```

An object that omits `type`, an object whose `type` is unknown, and a plain string all return `400`. The result is the same whether the request targets a Slack channel or a workspace.